Change review at a rail operator requires a rollback column for every step, and the developer of its internal maintenance-log assistant has three blank cells in the safeguards plan for Claude Platform on AWS.

For Enterprise Frontier Safeguards (EFS), in beta, each cell gets a different answer:

- **Getting access for the organization:** the team can't reverse it alone. Removing access means contacting the Anthropic account team.
- **Attaching a customer-managed key:** no rollback. The attachment is permanent.
- **Using customer-owned storage:** partial. The team can change its bucket or stop using it, but stopping takes the workspace off EFS.

Because some of these choices can't be undone, the plan should be settled before setup starts. The key is the only optional step, so the reviewers can drop it without blocking EFS.